**No print statements left, yet messages still get garbled**

Henrik, a freelance developer, searched his Java project and deleted each `System.out.println()` and `System.out.print()` call. His server, which a desktop AI app launches and talks to over standard input and output, still misbehaves. He has not looked at where his logging library sends its lines.

That library is the next suspect. In a STDIO-based Model Context Protocol (MCP) server, any write to standard output (stdout) corrupts the JSON-RPC messages and breaks the server, whether it comes from a print call or from a logger. The logging best practice for a Java MCP server has two parts: use a logging library that writes to stderr or to files, and make sure that any configured logging library will not write to stdout.

Henrik should review each logger's configured destination and point it at stderr or a file. HTTP-based servers can log to standard output safely.